Leila has filled in the proxy settings on one pilot machine at her publishing house. Before forty editors and six web developers receive the same settings, she wants evidence that both ordinary conversations and coding work go through.

Claude Desktop on third-party (3P) offers two levels of checking for a self-hosted LLM gateway. In the configuration window (**Developer > Configure Third-Party Inference…**), **Test connection** sends a test request to the gateway. To try real sessions on the device, Leila clicks **Apply Changes** and **Save & Restart**, then sends one message in the Claude tab and another in the Code tab. If either message fails, she troubleshoots the gateway before going further. Auto mode checks should be tested as well. With those results in hand, she can export the configuration for the other devices.